**Provisioning scripts should stop at `/mnt/memory`**

A setup script for a self-hosted Claude Managed Agents host should create the parent `/mnt/memory` and nothing beneath it for individual memory stores. In this beta feature, each per-store directory exists only from the moment the worker claims a session until it is done with it. If the worker finds the location occupied, even by a directory with no contents, the work item fails. That location is the store's `mount_path`, spelled `MountPath` in Go and C# and `mountPath` in PHP and Java.